**Q: Do I need to keep my Claude Code cloud session open while a connector's long job runs? I assumed leaving would lose the result.**

No, you can leave. When the job runs as an MCP task, meaning a tool call that the MCP (Model Context Protocol) server runs as a longer job, a Claude Code cloud session or claude.ai chat doesn't need you present. Once the task completes or fails, Claude usually picks up the result without being prompted, even in a session that stopped for inactivity.

"Usually" is not a guarantee. If you come back and the result hasn't arrived, send a message in that session or chat, which makes Claude Code check the task again.